**24 hours and 72 hours of silence**

Twenty-four quiet hours on an open incident is the suggested point for a "looks stale" nudge in Anthropic's oncall-kit, and seventy-two is the suggested point for listing it as a zombie in the handoff. Neither figure is fixed until a person on the team chooses it. Crossing either limit affects only Claude's messages and causes no change to anything. The `oncall-setup` skill asks for these staleness/zombie windows in its Interview phase.